**How to Use Claude Code for Testing, Following Anthropic's Teams**

These steps are assembled from separate team practices that Anthropic reported in "How Anthropic teams use Claude Code" on July 24, 2025.

1. **Start from pseudocode.** Anthropic's Security Engineering team asked Claude for pseudocode, guided it through test-driven development (writing tests ahead of the code that must pass them), and checked in periodically. This replaced a pattern of "design doc → janky code → refactor → give up on tests," and Anthropic said the resulting code was more reliable and testable.

2. **Have tests written for each new feature.** The Product Design team used Claude Code to write comprehensive tests for new features.

3. **Describe the test when the language is unfamiliar.** For languages like Rust, the Inference team explained what it wanted to test and let Claude write the logic in the codebase's native language.

4. **Ask for explanations of unfamiliar functions.** Inference members without ML backgrounds had Claude explain model-specific functions. Research that normally needed an hour of Google searching took 10-20 minutes, which Anthropic called an 80% reduction.

5. **Put tests inside an autonomous loop.** Product Design fed Figma design files to Claude Code and set up loops in which it wrote the feature code, ran tests and iterated continuously. The team reviewed the solutions before final refinements. In one case, Claude built Vim key bindings for itself with minimal human review.

6. **Automate routine review.** Through GitHub Actions, Product Design automated Pull Request comments, leaving formatting issues and test case refactoring for Claude to handle automatically.